An error in one part of a colleague's Claude Cowork artifact can mean that the person viewing it lacks access to the data source behind that part. The sharer's data is not displayed in its place. The cause is how shared live artifacts, made in Cowork before August 19, 2026, work: each one connects through the connectors and data sources of whoever opens it, not those of the person who shared it.